Claude Code's built-in safety check, until it ends, takes over Auto mode review in Claude Desktop on an LLM gateway, with a card or notice, in three cases:

- No result comes back.
- The model provider answers that it doesn't run the review or has turned it off.
- The request gets `400`, `403`, `422`, or a `500` or `502` without a `request-id` response header, then succeeds when resent without asking for the review.

If Anthropic ended the check early for the organization, it doesn't take over in Code sessions when no result returns or when the gateway or provider refuses the review request.